**Not reviewed on a large skill or plugin in Claude Desktop on 3P**

**Not reviewed** is the skill scanning result that Claude Desktop on third-party (3P) shows when a scan produces no outcome. Request length is one cause. A 1 MB skill or plugin can be longer than 200K tokens, so its scan relies on the model's 1M-token context window. If the provider or gateway rejects requests of that length, the scan fails, and clicking **Retry** fails in the same way. Before Claude Desktop 20.10192.0, a user who edited a skill then can't go back to its earlier version.